`usage.iterations` ends with the entry whose token counts reflect the effective context size after threshold compaction, the Claude Messages API beta (`compact-2026-01-12`) that replaces older content with a summary. In this example, the `compaction` step had 180,000 input tokens, and the `message` step that followed worked with 23,000:

```json
"iterations": [
  { "type": "compaction", "input_tokens": 180000, "output_tokens": 3500 },
  { "type": "message", "input_tokens": 23000, "output_tokens": 1000 }
]
```